# When, who decides, and how you find out: preservation outside a CMEK key

An organization that uses customer-managed encryption keys (CMEK) has its stored Claude data encrypted under its own key. Anthropic may still preserve specific records under Anthropic-managed encryption, outside that key. Three questions describe this exception.

**When can it happen?** Only in three narrow cases. The first is a legal requirement to retain records, such as material reported to NCMEC under 18 U.S.C. § 2258A. The second is an exigent risk of serious harm, for example CBRNE weapons development, offensive cyberattacks, or imminent threats of violence. The third is a violation of Section D.4 of Anthropic's Commercial Terms of Service, or of equivalent terms in another applicable agreement between the customer and Anthropic.

**Who decides?** In general, a person does. Preservation requires the explicit decision of a human reviewer and follows Anthropic's retention policy for commercial data. CSAM screening is the exception to that rule, so it would be inaccurate to say that a human reviewer decides every preservation.

**How does the customer find out?** Through the Compliance API Activity Feed. Every instance of preservation generates a corresponding event there, and the event carries a reason code that conveys the purpose of the preservation.

Note the difference in scope between the last two answers. The human-review requirement has one carve-out, while the Activity Feed event is generated for each instance of preservation.